Findings that were already logged do not change when a user of Anthropic's corporate-legal plugin, from the claude-for-legal repository, edits the materiality threshold in the practice profile. In an illustration where the threshold moves from $250K to $500K, the skills `/diligence-issue-extraction` and `/material-contract-schedule` start treating $500K as the cutoff, and the user has to re-run them to apply it retroactively. This behavior is described in one of the example explanations given in the `/corporate-legal:customize` skill.